**Q: Which Claude models dropped prefill? Planning a migration and need the cutoff.**

The cutoff is Claude 4.6. Starting with Claude 4.6 models and Claude Mythos Preview, prefilled responses on the last assistant turn are no longer supported. A prefill is text that you write yourself in the final assistant turn of a Claude API request as the start of Claude's response.

For your plan, list every prompt whose request ends with an assistant turn that you authored. Each of those relies on prefill and has to move to an alternative approach before it runs on Claude 4.6 models, later models or Claude Mythos Preview.